`downloadable` is a field on Files API list entries that matters when collecting the outputs of a Claude Managed Agents (beta) session. A list filtered by `scope_id` (the session ID) holds the agent's output files and also the input files that were mounted into the session. Code that wants only outputs should skip entries where the field is false, as in this TypeScript SDK loop:

```ts
for await (const f of client.beta.files.list({
  scope_id: session.id,
  betas: ["managed-agents-2026-04-01"],
})) {
  if (!f.downloadable) continue;
  console.log(f.filename);
}
```